A developer at an e-commerce helpdesk vendor has finished routing Claude requests to separate workspaces so that eligible merchants get zero data retention (ZDR) on Covered Models. His requests carry nothing that says which merchant they're for, and he keeps the list of eligible merchants in a spreadsheet.

The routing step for Legacy ZDR asks for more than choosing a workspace. A platform offering ZDR on Covered Models sends the customer's user profile ID with every request it makes on that customer's behalf. It also marks eligible customers on their profiles.

He therefore has two changes to make. Each request for a merchant needs that merchant's user profile ID, whichever customer workspace handles it, and the merchants confirmed as eligible need to be marked on their profiles.